**Code review: the `GetAlerts` tool of a C# MCP weather server**

The class under review comes from the C# version of the Model Context Protocol (MCP) "Build an MCP server" tutorial (docs version 2026-07-28). It exposes a tool, meaning a function that an LLM can call with user approval.

```csharp
[McpServerToolType]
public static class WeatherTools
{
    [McpServerTool, Description("Get weather alerts for a US state code.")]
    public static async Task<string> GetAlerts(
        HttpClient client,
        [Description("The US state code to get alerts for.")] string state)
    {
        using var jsonDocument = await client.ReadJsonDocumentAsync($"/alerts/active/area/{state.ToUpperInvariant()}");
        var jsonElement = jsonDocument.RootElement;
        var alerts = jsonElement.GetProperty("features").EnumerateArray();

        if (!alerts.Any())
        {
            return "No active alerts for this state.";
        }

        return string.Join("\n--\n", alerts.Select(alert =>
        {
            JsonElement properties = alert.GetProperty("properties");
            return $"""
                    Event: {properties.GetProperty("event").GetString()}
                    Area: {properties.GetProperty("areaDesc").GetString()}
                    Severity: {properties.GetProperty("severity").GetString()}
                    Description: {properties.GetProperty("description").GetString()}
                    Instruction: {properties.GetProperty("instruction").GetString()}
                    """;
        }));
    }
}
```

**Declaration.** The method follows the C# MCP SDK convention. `[McpServerTool, Description("...")]` sits on the method, and the `state` input has a separate `[Description("...")]`.

**Request.** `ReadJsonDocumentAsync` is not an SDK method. It is an `HttpClient` extension written in the same project, which performs a GET, calls `EnsureSuccessStatusCode()` and parses the body into a `JsonDocument`.

**Empty case.** Alerts arrive in the `features` array of the National Weather Service response. An empty array produces the sentence "No active alerts for this state." as an ordinary return value.

**Formatting.** Five lines come out of each alert's `properties` object. Four labels match their JSON fields (`event`, `severity`, `description`, `instruction`), while Area is filled from `areaDesc`. All alerts end up in one string, divided by `"\n--\n"` with two hyphens.

**Running it.** `dotnet run` starts the server, which then waits for requests on standard input/output. For that reason a reviewer should reject any `Console.WriteLine()` or `Console.Write()` added to this method: text on stdout corrupts the JSON-RPC messages and breaks a STDIO server.